**Filling in the fact sheet for a board-game rules assistant**

Before launch, a tabletop publisher asks its developer for a short technical summary of the service behind its rules assistant: how mature it is, where it runs and what it keeps. For Claude Managed Agents, the answers are these.

The feature is in beta and uses the beta header `managed-agents-2026-04-01`. It is offered, in beta, on the Claude API, Amazon Bedrock and Claude Platform on AWS, with the web fetch and web search tools unavailable on Amazon Bedrock. Sessions are stateful resources, and their transcripts persist until you delete them, so clearing old test sessions is the developer's job. Claude Managed Agents is not eligible for zero data retention (ZDR). The one exception is self-hosted Managed Agents under Legacy ZDR.